A university research lab has a dozen graduate students writing simulation code with Claude Code, and Tomás, who administers their tools, has decided they should all work at the high effort level. He has the organization's configuration file open and needs to know what to type and whether the students' installed versions will honor it.

The setting is `lockedEffortLevel`. Tomás adds it to the managed settings, the `managed-settings.json` file for Claude Code, with the level everyone should use as its value:

```json
{
  "lockedEffortLevel": "high"
}
```

This locks one effort level for the whole organization, so every student works at `high`. The version matters: the lock works in Claude Code 2.1.340 and later, so Tomás checks that the students are on at least that release. Anthropic announced the setting in the Claude changelog on Dec 8, 2026.